Denying an MCP server or disabling claude.ai connectors in Claude Code does not require editing the top-ranked managed source. From v2.1.273 onward, a `managed-settings.json` file can do it even when an MDM policy or remote settings outrank that file and supply most other keys. Any admin source counts, which excludes the user-writable HKCU registry. The two keys with this reach are `deniedMcpServers`, where a listed entry is enough, and `disableClaudeAiConnectors`, where the value `true` is enough.